**Don't display `null` as "Claude is off"**

A dashboard that shows a `null` `enabled` setting as "off" can misreport a Slack channel in Claude Tag. In a read of stored values, an inherited setting comes back as `null` in the JSON. Whether Claude is on is learned by reading what applies in the channel, not what the channel stores. Stored-only results are what the Get Slack Channel endpoint gives when the request lacks `include_inherited`. The endpoint is part of the beta Claude Tag API for Claude Enterprise organizations.